The owner of an independent bookstore wants her written job offer in the candidate's hands tonight. She has no e-signature tool connected and cannot remember whether she settled on the higher or the lower hourly figure.

Anthropic's Small Business plugin handles this through its hiring-screener skill. With DocuSign connected, Claude routes the offer letter for signature. Without it, Claude produces the DOCX and PDF, and the owner sends them. Either way, the owner approves the exact document and the recipient before it goes anywhere.

Her uncertainty about the rate has to be resolved first. The skill tells Claude not to send an offer before the owner has confirmed the numbers in it, because an offer letter is a commitment and, in its words, "a wrong rate in writing is a conversation nobody wants to have twice."